"People should be creating things that matter, not micromanaging AI" was the view offered alongside the statement that greater autonomy in Claude Opus 4.6 is core to Lovable's values. The same speaker, quoted in an Anthropic article of February 9, 2026 on early access testing, judged the model to be more autonomous and "an uplift in design quality." He was Fabian Hedin, a co-founder of Lovable.